How do you stop machines from ending up on different releases of the Anthropic Terraform provider? The choice of release happens in `terraform init`, which takes the newest one and writes it down. Share that record through version control, and every machine stays on the recorded release until you run `terraform init -upgrade`. The file to commit is `.terraform.lock.hcl`.